**An upload that never appeared in the transfer log**

Graham tracks uploads to a data-processing server by reading its SFTP log. An analyst on a Windows laptop attached a spreadsheet through Claude Desktop, yet the log has no entry.

The analyst used an SSH remote session, where Claude Code runs on the server. With Claude Desktop 4.23118.0 or later on Windows, if the device connects with its OpenSSH client and the login asks for a one-time code or a PIN, the app can transfer files such as attachments without the host's SFTP service.

Connecting with the app's built-in SSH client sends those transfers through SFTP, but that client supports less of the user's SSH configuration. Even then, the SFTP log doesn't show every file that a session touches, so Graham should audit file access on the host, for example with `auditd` on Linux.